# Decision guide: which safeguards does a Claude-driven desktop need?

The computer toolset in the Anthropic Python SDK (`computer_toolset_20260801`, used through `client.beta.messages`) lets a model see and operate a desktop through a driver that you write. Screen content steers the model: a web page, a document or a message can try to make it type into the wrong window or set off a consequential action. These questions show what to put in place.

**Is the target anything other than a throwaway machine?** Then three measures come before the first run: isolate the desktop, gate consequential actions with `confirm` (the callback asked before each call), and treat the screen as untrusted.

**Where should the desktop run?** Use one container or VM per session, without credentials or host mounts, and limit egress to the hosts the task requires. Keep the API key, the toolset and the model loop outside it.

**Can an installed application send, pay or delete?** If so, have a person approve clicks in addition to typing. The callback is given the tool and its input only, and a click's input does not tell it what the click does on the screen.

**Could a terminal, run dialog or launcher gain focus?** Whatever is typed into one of them runs as a command, so typing belongs behind `confirm`.

**Does your code read anything back from the desktop?** Clipboard text, window titles and screen contents all count as untrusted input. Never execute them, save them as trusted or pass them on unchecked.